# Code review: a shell script that reads a Claude API federation rule

A teammate submitted this bash script, which uses curl to call the Claude API's Get Federation Rule endpoint and save one workload identity federation rule to a file.

```bash
curl https://api.anthropic.com/v1/organizations/federation_rules/$FEDERATION_RULE_ID \
    -H 'anthropic-version: 2026-10-21' \
    -H "Authorization: Bearer $ANTHROPIC_API_KEY" > rule.json
```

**Comment 1, on the bearer value.** The URL and headers are correct. The pull request description says that `ANTHROPIC_API_KEY` will hold our Admin API key, and that needs to change. This endpoint only works with an OAuth access token scoped to `org:admin`, so please put that token in the variable.

**Comment 2, on the version header.** You asked whether `anthropic-version` is mandatory. It is optional for this endpoint. Keeping `2026-10-21` is fine.

**Comment 3, on what `rule.json` will contain.** The object has `type` set to `"federation_rule"`. Alongside that come `id`, `name`, `description`, `issuer_id`, `issuer_name`, `match`, `target`, `attributes`, `oauth_scope`, `token_lifetime_seconds`, `workspace_id`, `workspace_ids` and `applies_to_all_workspaces`. The follow-up script can read its summary columns from these fields.

**Comment 4, on change history.** The ticket also asks who last edited the rule and when. The same response answers that, since it holds three pairs of timestamp and actor fields:

| Event | Timestamp | Actor |
|---|---|---|
| Created | `created_at` | `created_by_actor_id` |
| Updated | `updated_at` | `updated_by_actor_id` |
| Archived | `archived_at` | `archived_by_actor_id` |

Approved once comment 1 is addressed.